**`name` and `title` on an MCP `Resource`**

In the Model Context Protocol (MCP) 2026-07-28 schema, a `Resource` (a known resource the server can read) has two labels. `name` is required and is intended for programmatic or logical use. `title` is optional and is intended for UI and end-user contexts, written so that even people unfamiliar with domain-specific terminology can understand it. When a resource has no `title`, `name` should be used for display.

```json
{
  "uri": "file:///project/README.md",
  "name": "README.md",
  "title": "Project Documentation"
}
```